**Q: Streaming or not, same URL ending? Raw HTTP, Claude on Google's Agent Platform.**

No, the ending changes. HTTP requests to Claude Models on Google Cloud (Google managed), the offering that Google operates inside Agent Platform, go to an Agent Platform endpoint URL, and its suffix tells the service which kind of response you want:

| Request type | URL ends in |
| :--- | :--- |
| Regular (non-streaming) | `:rawPredict` |
| Streaming | `:streamRawPredict` |

If your HTTP client builds the URL from parts, make the suffix depend on whether the call streams. A helper that always appends `:rawPredict` covers only the non-streaming case. That same endpoint URL is also where the model is named, so a cURL body leaves `model` out.